Claude Fable 5.2 targets demanding reasoning and long-horizon agentic work, meaning agent tasks that run over a long stretch. It is the current Fable and the most capable Anthropic model that all customers can use. That status does not make it the starting point for most workloads. Begin with Claude Opus 5.6, try higher effort, and move to `claude-fable-5-2` when evals still fall short.